An analyst at a lending company has a suspicious application in front of her with an email address, a mobile number and the IP address it was submitted from. Checking each one in isolation is slow, and she would like to look at them side by side and get a plain explanation of what the results mean before she writes up the case.

The Trustfull connector, listed on the Claude marketplace, is designed for this kind of work. It brings Trustfull's fraud intelligence and risk assessments into Claude. Through it she can retrieve risk signals and reason codes, investigate multiple identifiers together, and ask Claude to analyze and explain the findings. In practice she adds the connector from the listing with "Add to Claude", gives Claude the email, phone number and IP address, and asks it to pull the Trustfull results and explain them.